A backend developer named Tomás asks Claude to run a database migration on a staging server through Claude Desktop, and the work is interrupted partway. Later he sees that Claude picked the job back up, and he wonders whether the migration ran twice.

It may have. In a Claude Desktop SSH remote session, the Claude Code engine works on the host, and when it ends mid-turn, Claude Desktop can start a fresh engine and tell Claude to continue. A turn is Claude's work until it finishes responding. A command that was cut off, such as a migration or a delete, may be half done, or it may still be running where Claude Desktop can't see it. Claude can start that command again.

Tomás shouldn't assume a single clean run, and checking the database's state shows what actually happened.